One user of Wen's Claude Code plugin keeps projects in a folder called `Client Work`. On that machine the plugin's hook fails, because the folder name gets split at the space into two pieces.

Each path that Claude Code substitutes for a variable such as `${CLAUDE_PROJECT_DIR}` (the project root) or `${CLAUDE_PLUGIN_ROOT}` (the plugin's installed location) has to stay a single argument. There are two ways to ensure that:

- For hook commands, use exec form, which lists arguments in `args`. Each path is then one argument and needs no quoting.
- For shell-form hooks, whose `command` is passed to a shell, and for monitor commands, wrap the variable in double quotes so a path with spaces stays one word.

If Wen keeps shell form, the command text looks like this:

```text
"${CLAUDE_PLUGIN_ROOT}"/scripts/format.sh "${CLAUDE_PROJECT_DIR}"
```